"Your Work Through the Lens" is the exercise in the Creative Value Lens lesson of Claude Academy's AI Fluency for Creative Work course. Learners pick three real pieces of their own work and rate each on the lens's three kinds of value: Expression, Connection and Distinctiveness. Every rating needs a reason, and the reason must be specific to that piece rather than to the category the piece belongs to.